**Comparing the tool groups in the Specter plugin for Claude**

Specter, a company discovery and research plugin in the Claude marketplace, lists its tools by name. Sorted by what each name refers to, they fall into four groups of different sizes.

**Lookup tools.** Three names begin with `find_`, one per kind of subject: `find_company`, `find_investor` and `find_person`. Two further tools sit alongside them, `get_person_email` and `get_entity_memberships`.

**Company tools.** This is the largest group, with ten names that all start with `get_company_`:

```
get_company_profile
get_company_intelligence
get_company_competitors
get_company_acquisitions
get_company_funding_rounds
get_company_ipos
get_company_latest_revenue
get_company_latest_valuation
get_company_news_signals
get_company_investor_interest_signals
```

**Investor tools.** Only three names start with `get_investor_`. They are `get_investor_profile`, `get_investor_funding_rounds` and `get_investor_interest_signals`.

**List and saved-search tools.** Lists have four tools: `create_list`, `delete_list`, `get_lists` and `get_list_items`. Saved searches have two, `create_saved_search` and `delete_saved_search`.

Setting the company and investor groups side by side shows a partial symmetry. Both have a profile tool, both have a funding-rounds tool, and both have a tool for investor interest signals. The other seven company tools, covering intelligence, competitors, acquisitions, IPOs, latest revenue, latest valuation and news signals, have no counterpart with the `get_investor_` prefix.

The verbs differ between groups as well. Every company and investor tool begins with `get_`, while the `create_` and `delete_` names belong to lists and saved searches.